The "Time Paradox" is a core concept in scientific-problem-selection, a skill in the Bio-Research plugin of Anthropic's knowledge-work-plugins repository. It describes how scientists typically divide their time: days go to choosing a problem, and years go to solving it. According to the skill, this imbalance limits impact, and its aim is to help scientists invest more time in choosing wisely.